**We enabled the Compliance API last week, and I expected the Activity Feed to include our whole history. Almost everything older is missing, but a few early events are there. Is this a bug?**

That pattern can be normal. The Activity Feed starts recording when the Compliance API is first enabled for your organization, and activity from before that moment is not backfilled. No query will bring back chats or uploads that were never recorded.

The early entries may come from Access Transparency. When an organization is enrolled in it, Access Transparency events are recorded even while the Compliance API is off. The feed can therefore contain some of those events dated before the API was first enabled.